Developers who run sessions with self-hosted sandbox environments on the Claude API do not have to write their own heartbeat calls. Record Heartbeat, the beta endpoint that keeps a work item's lease maintained, gets invoked automatically, and so do the other environment work endpoints. Their entries in the API documentation exist for reference only. The component that makes these calls while orchestrating the sessions is the pre-built environment worker, which comes with the SDKs and the CLI.